**The ten resource kinds a Linear webhook can name**

Ten kinds of Linear record can be named when a webhook is created: `User`, `Attachment`, `Document`, `ProjectUpdate`, `Reaction`, `IssueLabel`, `Cycle`, `Project`, `Comment` and `Issue`. Labels appear under the name `IssueLabel`, and project status posts under `ProjectUpdate`. These values go into the `resourceTypes` field of the input to `webhookCreate` in Linear's GraphQL API, as listed by the `linear-api` skill that Anthropic publishes in its claude-tag-plugins repository.